Picking up a project from a colleague on leave, an engineer at a ski-resort pricing tool finds three half-written approaches for deciding which resorts can get no-retention service. Only one can be right.

The method for checking zero data retention (ZDR) eligibility on Claude Platform follows from what Anthropic has told the company. The resorts are its "end customers", and there are three cases:

- **Anthropic approved the company's eligibility criteria in writing.** Apply the criteria to each end customer, then check the ones that don't meet them against Anthropic's eligibility list.
- **No criteria were approved.** Get the eligibility list.
- **Anthropic said that end customers apply to Anthropic directly.** Skip this check and follow the process called "Let end customers apply for zero data retention".

The check covers certain models only, and an eligible resort also needs a direct agreement with the company.